Five developers at an online shop all want Claude Code to query the staging database, and each has been setting up the connection separately. One of them, Ife, also uses a browser tool that nobody else cares about and would rather not push it onto the group.

Both connections are Model Context Protocol (MCP) servers, which give Claude access to external tools such as databases, APIs and browsers. Claude Code separates them by audience. The project's `.mcp.json` file holds the project-scoped servers that the whole team uses. Personal servers that a user wants to keep to themselves go in `~/.claude.json` in the home directory instead.

The staging database server is configured once in `.mcp.json` for all five developers. Ife's browser server goes in her own `~/.claude.json`, where it remains hers alone.